**Showing a wrapper's name in Claude Code's exit message**

At exit, a local Claude Code session prints `claude --resume <session-id>`. People who launch Claude Code through their own script, say one called `mytool`, can have the line read `mytool --resume <session-id>` instead. The wrapper achieves this by assigning its name to `CLAUDE_CODE_RESUME_HINT_COMMAND`, supported from Claude Code v2.1.323. Two cases are disregarded: a name that fails the pattern `^\w[\w-]*$`, and a value supplied through the `env` block of a settings file.